**Worked example: research notes kept with the Claude API memory tool**

A research agent compares model organisms for aging studies and has the `memory_20250818` tool, whose file operations the application executes itself. The Python dictionaries below are tool inputs, and the results described are those of the Claude Cookbook's sample handler.

The first call follows from the system prompt that the Claude API injects automatically with this tool, whose protocol reads "always view your memory directory before doing anything else":

```python
{"command": "view", "path": "/memories"}
```

In the sample handler, `view` falls back to `/memories` when `path` is absent. For a directory it lists the entries, and it reports when there are none. In a first session the directory holds nothing and the answer is `(empty directory)`.

After the review documents are read, the findings go into a file. `create` carries `path` and `file_text`:

```python
{"command": "create",
 "path": "/memories/aging_model_organisms_comparison.md",
 "file_text": "C. elegans: ~18 days.\nMouse: ~24-30 months."}
```

Adding a line uses `insert`, with `path`, `insert_line` and `insert_text`:

```python
{"command": "insert",
 "path": "/memories/aging_model_organisms_comparison.md",
 "insert_line": 2, "insert_text": "Killifish: 4-6 months."}
```

The remaining commands have their own fields: `str_replace` takes `path`, `old_str` and `new_str`, `rename` takes `old_path` and `new_path`, and `delete` takes only `path`.

In a follow-up session the opening `view` lists the saved file, and a `view` of the file itself returns the text with numbered lines:

```
   1	C. elegans: ~18 days.
   2	Mouse: ~24-30 months.
   3	Killifish: 4-6 months.
```

This is just-in-time context retrieval: the notes enter the window when requested and are not loaded upfront. A long-running workflow depends on that, because loading everything at once would overwhelm the context window.